Reviewing a pull request, Mateo worries that saving an agent's conversation to Postgres will fire a separate insert for every entry, and that rows might come back shuffled when the conversation is read again.

The pull request copies in the reference `PostgresSessionStore` from the Claude Agent SDK for Python, an example implementation of `SessionStore`, the protocol for mirroring session transcripts to a backend. Its `append()` method writes its entries with a single multi-row statement of the form `INSERT ... SELECT unnest($entries::jsonb[])`, producing one row per transcript entry. Its `load()` method reads them back with `SELECT entry ... ORDER BY seq`, where `seq` is a `bigserial` column that orders entries within a `(project_key, session_id, subpath)` key.

Mateo still asks for a load test. The adapter is reference code, not maintained for production, and the SDK's conformance suite proves correctness, not resilience.